The Usage and Cost Analytics API has a beta feature that splits a Claude Enterprise organization's usage and cost by claude.ai project, by project tag, or by both at once. A project tag is a label, such as a cost code, that the organization attaches to a project. With these groupings, spend can be followed for each project or for each code. The beta header for the feature is `analytics-usage-cost-2026-08-24`.